A declined cookbook proposal can be reconsidered, according to a sample reply in Anthropic's claude-cookbooks repository, on the condition that the contributor reframes it around the questions the reply lists. The stated ground for declining is that the cookbooks concentrate on showing Claude's native API capabilities directly. This sample is the Proposal Decline Response, found in the `review-issue` command at `.claude/commands/review-issue.md`.